**Q: I already resend the request when streamed tool JSON throws `ValueError`. Same treatment when it parses but a required field is missing?**

No, answer it. The resend exists because `ValueError` in the Anthropic Python SDK fires before the `tool_use` block completes, leaving no ID to respond to. A call that parsed but failed your validation has a usable `block.id`, so Claude gets an error `tool_result` and the tool is not run:

```python
for block in tool_uses:
    args = block.input
    if not (isinstance(args, dict) and isinstance(args.get("path"), str)
            and isinstance(args.get("contents"), str)):
        tool_results.append({
            "type": "tool_result",
            "tool_use_id": block.id,
            "is_error": True,
            "content": json.dumps({"INVALID_JSON": json.dumps(args)}),
        })
        continue
```

The content wraps the rejected arguments under an `INVALID_JSON` key. This check matters for tools with `"eager_input_streaming": True`, whose input the server does not validate.